**A compaction step that forgets to delete**

An agent on `claude-sonnet-5-5` compacts its history, sends the compaction block, and leaves the summarized messages where they were. This is one way to get a 400 error from the Claude API with no hint about which part of the request changed. Since the message offers no lead, line up the requests and compare them by hand. The text to recognize in the error's `message` is "The block is bound to a different conversation".